Suppose a user wants Claude to search Zoom meetings, pull recording resources and create follow-up docs. Two matters need settling: whether Zoom MCP fits the job, and how to set up a safe Claude workflow for it. The Zoom plugin in `anthropics/knowledge-work-plugins` handles both through its `/setup-zoom-mcp` slash workflow, and its README uses this very request as the example:

```text
/setup-zoom-mcp I want Claude to search meetings, pull recording resources, and create follow-up docs
```